Some .NET code expects an `HttpResponseMessage` object rather than a deserialized class. The Anthropic C# SDK can supply the underlying one for a Claude API request. Make the call through `WithRawResponse`, which switches a client or service method to raw access, and then read the object from the result's `RawMessage` property. The example assumes an `AnthropicClient` named `client`.

```csharp
using Anthropic.Models.Messages;

MessageCreateParams parameters = new()
{
    MaxTokens = 1024,
    Messages = [new UserMessageParam { Content = "Hello, Claude" }],
    Model = Model.ClaudeOpus5_6,
};

var raw = await client.WithRawResponse.Messages.Create(parameters);
var underlying = raw.RawMessage;
```